**Claude Opus 5.5 and computer use, by platform**

For Claude Opus 5.5, the accepted form of computer use (Claude's desktop control tool) depends on where the model is called. The Claude API and Google Cloud take only the computer toolset and answer the earlier `computer_20251124` tool with a 400. Amazon Bedrock is the exception and still accepts `computer_20251124` for this model. The toolset entry is:

```json
{"type": "computer_toolset_20260801"}
```